Claude Projects provide persistent context for repeated work. A team uploads its playbooks, templates and term lists to a Project once, and Claude references them automatically in every conversation within that Project. High-volume legal work such as reviewing non-disclosure agreements (NDAs) is a natural fit, since a firm would otherwise have to explain its review standards again for each contract that arrives.